**I assumed the AI roles in Claude Academy's creative course were ranked by how many hours I spend using AI. Is that how they're sorted?**

No, time spent isn't the sorting rule. In the Claude Academy course "AI Fluency for Creative Work", the five AI roles (No AI, Consultant, Tool Builder, Co-Creator and Medium) split along one dividing line: does AI-generated material appear in the final work that the audience encounters? To place a particular use of AI on one side or the other, look at the finished piece your audience reads, sees or hears, and ask whether anything AI generated is in it. That question separates No AI, Consultant and Tool Builder from Co-Creator and Medium.